# Worked example: creating and updating the workshop's slide agent

This example follows the CLAUDE.md instructions of the Eval-Driven Agent Development workshop (anthropics/cwc-workshops), where a Claude Managed Agent that generates slide decks is defined in YAML and managed with the `ant` CLI.

A participant asks Claude to set up the agent resources. Claude pipes the definition into the create command:

```
ant beta:agents create < ./resources/agent.yaml
```

The output contains an `id` and a `version`. Both go at the top of the YAML file as extra keys:

```diff
+ id: agent_abc123...
+ version: 1
  name: workshop-pptx-01-polish
```

The environment file, `workshop-pptx.environment.yaml`, gets the same treatment with one difference. CLAUDE.md notes that environments are not versioned, so only the `id` is recorded there. Claude also updates `AGENT_ID` and `ENVIRONMENT_ID` in `src/create-slides.ts`.

Later the participant asks for the agent to be updated. The same file is piped into the update command:

```
ant beta:agents update < ./resources/agent.yaml
```

Claude reads the new version from the response and bumps the key in the file, leaving the `id` line unchanged:

```diff
  id: agent_abc123...
- version: 1
+ version: 2
  name: workshop-pptx-01-polish
```

Suppose the agent then suddenly returns a 404. CLAUDE.md gives the probable cause as Claude being run in a different terminal, and the fix as loading `ANTHROPIC_API_KEY` from the `.env` file. That file exists because setup tells Claude to copy the key there from the environment, guarding against a reopened terminal that has lost it. The copy step never overwrites an `.env` that already contains a key.